Whether setup of Anthropic's litigation-legal plugin starts, resumes or is skipped depends on what the practice profile CLAUDE.md contains. A complete profile, with no placeholders and no pause comment, is treated as configured and protected: overwriting takes `--redo` or asking the user. Leftover `[PLACEHOLDER]` markers without a pause comment mean the template was never finished, so Claude is told to offer a fresh start or a resume at the placeholders. The comment `<!-- SETUP PAUSED AT: -->` leads to an offer to continue from that section, and no file at all means the interview begins. This is the cold-start check in the `cold-start-interview` skill (anthropics/claude-for-legal).